**Q: Claude Code won't load one of my rules files because "a Read deny rule covers it". I checked, and none of my deny rules mention that path. What am I missing?**

Check whether the file is reached through a link. In the `Instruction file not loaded` notice, the reason `a Read deny rule covers it` means a `Read` deny rule, a permission rule that blocks reading, matches either the memory file's path as written or the place a link on that path leads. A rule that never matches `.claude/rules/shared.md` can still withhold that file by matching its link target.

To load the file, remove the matching rule or narrow it so it no longer covers the file, then start a new session. If the block is deliberate, leave it; the session runs without those instructions.